Production use of a Claude application reveals new ways to fail, test cases become saturated, and the judge that scores outputs can drift. Each change has a matching response in the application's eval: the new failure mode is added as a case, the saturated case is made harder, and the drifting judge gets re-calibrated. Maintaining an eval in this way is called treating it as a living suite, and an auditor can recommend it whether or not the audit uncovered any problems.